**Cancelling on claude.ai or Claude Desktop**

Settings > Billing is where a Claude Pro, Max, or Ultra plan is cancelled if it was bought on the web version of Claude (claude.ai) or in Claude Desktop for Mac, Windows, or Linux. The steps are:

1. Log in on a web browser, or open the desktop app.
2. Click your initials or name in the lower left corner.
3. Select "Settings" from the menu.
4. Go to Settings > Billing and click the "Cancel" button.

Do this at least 24 hours before the next billing date to avoid the next charge.